**`depth` in `find_one_by`**

`depth` is a Number field of `find_one_by` in the `anthropic_beta_memory` data source of the Anthropic Terraform provider. It sets how far below `path_prefix`, the path that results must start with, to list memories. The default of `0` lists every memory below the prefix. A value of `1` lists only the direct children, and deeper memories are then grouped into `memory_prefix` items.

```hcl
find_one_by = {
  path_prefix = "/notes/"
  depth       = 1
}
```